**How to check Claude API headroom before a product launch**

A launch that will raise traffic calls for a look at current peaks first. The Claude Console shows those peaks next to the organization's Claude API rate limits.

1. Open the **Usage** page at `platform.claude.com/spending/api-usage`. Besides its token and request charts, it has two separate rate limit charts. Each one presents metrics for a given rate limit, such as the limit for one model.

2. Read the **Rate Limit - Input Tokens** chart. It plots the hourly maximum of uncached input tokens per minute and your current input tokens per minute rate limit. The gap between the two is your room to grow on input.

3. Note the cache rate on that same chart. It is the percentage of input tokens read from the cache, and it helps you learn how to improve your caching.

4. Switch to the **Rate Limit - Output Tokens** chart. It shows the hourly maximum output tokens per minute and your current output tokens per minute rate limit.

5. Find the hours in which either maximum comes closest to its limit. Those hours are your peak use, and they indicate which rate limits to request.

6. If the launch needs more capacity, go to the **Rate limits** page at `platform.claude.com/spending/rate-limits` and choose **Request tier increase**. The same button requests a higher monthly spend cap, which is the most the organization can spend on the API in a calendar month. On Claude Platform on AWS, the button is named **Request higher limits**.

7. When the need is urgent, contact Anthropic support at `support.claude.com`, which can also raise limits.